Closing one customer's account in a home-renovation quoting tool triggered four notifications, though the developer made a single archive call. The customer had three services connected.

That count is expected in Claude Managed Agents (beta, header `managed-agents-2026-04-01`). A vault groups one end user's credentials, and its lifecycle webhooks cascade. Archiving a vault emits `vault.archived` plus one `vault_credential.archived` event for each credential inside it, so three credentials yield four events. Deletion follows the same pattern: `vault.deleted`, plus `vault_credential.deleted` for each credential.

The two credential events also fire when a single credential is archived or deleted directly. A handler that receives `vault_credential.archived` therefore cannot assume the whole vault was retired. The developer can treat the vault-level events as the signal that the account's vault is gone, and the credential-level events as the signal that one connected service was removed, whichever way it happened.